**Q: I trimmed one old tool result, and now Claude Fable 5.1 reports several mismatch entries instead of one. Did I make several mistakes?**

One edit explains all of them. Preserved thinking binds each `thinking` block to everything before it, so every block after the edit fails the prefix check and each gets its own `thinking_mismatch_allowed` entry in `input_transformations`. The `reason` on these entries is always `prefix_binding_mismatch`.

This type appears on requests that got no error, for example on Claude Fable 5.1 when you send the beta header `thinking-binding-controls-2026-08-01` and leave `thinking.block_binding.prefix_mismatch_behavior` unset. A request that sets that field, to `"error"` or `"drop_block"`, never receives a `thinking_mismatch_allowed` entry.